Egress lockdown is the restriction on outbound network traffic in the Kubernetes tier of the Claude Cookbook recipe "Hosting your agent", which hosts a Python Claude Agent SDK agent. It combines two pieces: a Kubernetes NetworkPolicy and an allowlisting proxy. With both in place, an agent that has been prompt-injected can reach api.anthropic.com and nothing else. The measure belongs to the machinery around the container, so the agent image stays the same as on the Docker and Modal tiers.